The exit code of `ant apply --dry-run` is 0 whether the plan can be applied or is blocked. `ant apply` is the `ant` CLI command that syncs Claude API resources with files in a repository, and its dry run is informational only: the plan is printed, no resource is changed, and the lockfile `claude-lock.json` is not written. A CI job therefore can't use the exit status to decide whether an apply would go through.